**Claude Fable 5.2 and Claude Mythos 5.2 as the model you switch to**

Claude Fable 5.2 and Claude Mythos 5.2 can use thinking blocks, the reasoning returned on earlier turns, from these models:

* Claude Fable and Claude Mythos 5.2, 5.1, and 5
* Claude Opus 5.5 and Opus 5
* Claude Sonnet 5.5
* Claude Haiku 5.5
* Claude Opus 4.8, Sonnet 5, Haiku 4.5, and earlier Opus, Sonnet, and Haiku models

Blocks from Claude Opus 5.6 and Claude Sonnet 5.6 are unreadable to them. The API drops those for the request, without an error or a charge.